# Two shell sessions compared: recovering the first host on Docker Compose

Both sessions below recover the first host of a Claude Enterprise MCP tunnel after all of `data/` was lost. The tunnel uses a certificate authority (CA) that the setup component created, and every command runs in the deployment directory. On a research preview tunnel, these steps need release 3.0.0 or later.

## Session A: a current backup was restored

The restored server certificate might be expired, so the operator renews it and then creates both containers again:

```bash
docker compose run --rm -T setup renew-cert --output=dir:/data --renew-before=720h
```

Renewal suits this host only because it is the first host and doesn't use the organization's own server certificate. With your own server certificate you copy the current one, and an added host without one copies from the first host.

## Session B: no backup

The directory comes first, with mode 0700 and 65532 as owner and group:

```bash
sudo install -d -m 0700 -o 65532 -g 65532 data
```

The operator stores the connect token again and leaves the stack stopped. A CA created by setup means running setup with a new setup token, pasted at the prompt:

```bash
(
  printf 'Setup token: '; read -rs API_TOKEN; echo
  export API_TOKEN
  docker compose run --rm -T -e API_TOKEN setup </dev/null
)
```

The shorter `docker compose run --rm -T setup` is for runs that need no token, as with your own CA, so it doesn't fit this session.

After setup passes, both containers are created again unless a switch to a CA that setup added handled that. If the stored connect token was new, an Owner revokes its predecessor.